**Deciding who chooses whether a tool is called**

A request to Claude's beta Messages API that supplies tools can handle them in four ways: rule out tool use, name one particular tool, have any available tool used, or leave the decision to the model. Leaving it to the model is the `"auto"` type, which can be paired with the optional boolean `disable_parallel_tool_use` to turn off parallel tool use. All four behaviors are selected through the `tool_choice` parameter.

```json
"tool_choice": {"type": "auto"}
```